Every new project a program designer starts seems to begin from scratch, even though her organization has years of evaluations that nobody has time to read. She wonders whether AI could change that pattern. Nayid Orozco, AI Solutions and Delivery Manager at the humanitarian organization Prosper Global, spoke to this when Anthropic asked where AI takes the humanitarian sector from here. Orozco said the sector consistently underutilizes the learning from its own work, and that AI can move it to using that learning consistently and efficiently. According to Orozco, the change feeds better design, better implementation, and greater impact for people in the places where organizations work. At Prosper Global, Orozco said, synthesizing and drawing insight from large bodies of evidence used to be out of reach in most cases, and Claude puts it within reach.